**`AWS_PROFILE`, `AWS_SHARED_CREDENTIALS_FILE`, and `AWS_CONFIG_FILE`**

`AWS_PROFILE` names the active AWS profile for Claude Code on Amazon Bedrock. When it isn't set, the active profile is `default`. Claude Code reads that profile's `region` from the AWS shared credentials file and the shared config file while resolving the region. Two further environment variables, `AWS_SHARED_CREDENTIALS_FILE` and `AWS_CONFIG_FILE`, point Claude Code at non-default paths for those files.